To let Claude work with preprint data from bioRxiv and medRxiv, a user can add a connector offered in the Claude marketplace on claude.com. Preprints are research papers posted ahead of peer review, and this one connector reaches both servers. Its marketplace title is simply "bioRxiv", and its description calls it the bioRxiv Connector.